**Rename checklist for message content types in PHP?**

*I'm writing the upgrade notes for my team and want the class names and docblock types in one place.*

For the Claude PHP SDK at API version `2026-10-21`, these are the content renames:

| Before | After |
| --- | --- |
| `MessageParam\Content` | `MessageContentParam` |
| `BetaMessageParam\Content` | `BetaMessageContentParam` |
| `ContentShape` (PHPStan type) | `MessageContentParamShape` |

The PHPStan types of these classes take the new class name, and the last row shows the pattern. Remind the team to check annotations as well as `use` statements. The standard classes are in `Anthropic\Messages`, and the beta classes are in `Anthropic\Beta\Messages`.